**Same code, same `elst_` ID, now the user profile update fails with a 400. Why?**

*Our onboarding job sets `efs_edc_20261119` on new customers' Claude API user profiles. Beta header is present, nothing was deployed.*

A likely cause is that Anthropic retired that version of the zero data retention (ZDR) eligibility list; a mark naming a retired version is rejected with `400`. Don't simply paste in a fresh ID. Match the end customer against the newest version first, then mark them using that version's ID. In Python, with your own two IDs:

```python
client = anthropic.Anthropic()

profile = client.beta.user_profiles.update(
    "uprof_011CZkZCu8hGbp5mYRQgUmz9",
    policy_attestations={
        "efs_edc_20261119": {
            "type": "list",
            "eligibility_list_id": "elst_011CZkZEw1jJdr7oATSiWoB2",
        },
    },
    betas=["platform-efs-attestation-2026-11-05"],
)
```

A `400` can also mean the ID was never published or your organization lacks access to the list.